**Admin API keys in a Claude apps gateway: naming and rotation**

The admin API keys of a Claude apps gateway, listed under `write_keys` and `read_keys` in the `admin` block of `gateway.yaml`, are named static keys sent as `x-api-key`. Each one has an `id`, which the audit log records as `admin-key:<id>`, so every key is attributable. The fields are arrays so that keys can be rotated: add the new key, roll clients over to it, then remove the old key.

```yaml
admin:
  write_keys:
    - { id: terraform, key: "${GATEWAY_ADMIN_WRITE_KEY_TF}" }
```